Verifying a customer-managed encryption key (CMEK) and then attaching it to a workspace are each actions that make Anthropic check the key, and so is viewing it on claude.ai. This holds on both Claude Platform and Claude Enterprise. Every one of those checks leaves four access-denied errors behind, all of them expected. For a key in AWS KMS, the place where they appear is AWS CloudTrail.